**Can't we just launch Claude Enterprise with a generous retention window and tighten it in a few months once we've thought it through?**

The setting will let you, but your members pay for it. Retention decides how long conversation content is kept before deletion, and shortening the window later wipes out history that people accumulated under the longer one. That deleted content can't be brought back. Agree on the window one time, ahead of members building up work under a number you expect to revise. Do the thinking before rollout: choose against your existing data-governance policy and have the policy's owner approve the figure before you set it for the organization.